**I'm new to QuickDesign and mostly make product ads. What sorts of pictures is Nano Banana 2 actually meant for?**

The QuickDesign skill, part of the `quickdesign` plugin in anthropics/claude-plugins-community, recommends the Nano Banana 2 image-edit model for several jobs that fit product ads. One is an avatar holding or wearing a product when the product detail must be pixel-faithful; for that you supply several reference images, namely the avatar, the product from the side and the product from the top. Another is changing an angle or a state in an existing picture, such as an empty mouth where the source had a full one, or glasses taken off. The skill also lists a product on a white background, a lifestyle composite, and an image styled to a brand kit.